A developer behind a contract-review assistant notices that responses have become slower and more expensive, and she cannot tell whether her code altered the prompt or the cached copy simply vanished. Cache diagnostics on Claude's Messages API separates those two questions. When a request carries `diagnostics.previous_message_id` set to the prior response's `id`, the API compares the two requests' structure. The `diagnostics` field in the response then says whether her request changed, while `usage.cache_read_input_tokens` says whether the prompt cache hit. The comparison runs regardless of the cache outcome, so reading both values together points her to the right place.

```python
response = client.beta.messages.create(
    model="claude-opus-5-6",
    max_tokens=1024,
    cache_control={"type": "ephemeral"},
    system=SYSTEM,
    messages=messages,
    diagnostics={"previous_message_id": prev_id},
)
print(response.diagnostics)                    # did the request change?
print(response.usage.cache_read_input_tokens)  # did the cache hit?
```

In this Python SDK code, `prev_id` holds the previous response's `id`.